The `thread` argument works on an ordinary Python SDK request, and the same field can be sent from cURL or the CLI. Both turns of this Claude API message thread (beta) share `model` and `betas`. Only the first has `system` and the full `messages`; the second sends just the new message.

```python
client = anthropic.Anthropic()

first = client.beta.messages.create(
    model="claude-opus-5-6",
    max_tokens=1024,
    system="You are a travel assistant.",
    messages=[{"role": "user", "content": "I'm planning a trip."}],
    thread={"type": "create"},
    betas=["message-threads-2026-08-12"],
)

second = client.beta.messages.create(
    model="claude-opus-5-6",
    max_tokens=1024,
    messages=[{"role": "user", "content": "What should I pack?"}],
    thread={"type": "continue", "previous_message_id": first.id},
    betas=["message-threads-2026-08-12"],
)
```